**Default scan categories of the Claude Code Security Reviewer Action**

The default scan of the Claude Code Security Reviewer GitHub Action already includes five categories:

- Input Validation (SQL injection, command injection, XXE, etc.)
- Authentication & Authorization
- Crypto & Secrets Management
- Injection & Code Execution
- Data Exposure

Custom categories, which an organization adds through the action's `custom-security-scan-instructions` input, should complement these five and not duplicate them.